The CoCounsel Legal connector for Claude, from Thomson Reuters, is offered as a pilot. Its Claude marketplace listing says the connector "may be modified, suspended, or withdrawn at any time, in whole or in part, without notice." Those changes can therefore affect the entire connector or only some portion of it, and the terms promise users no advance warning.